Why save a chat history locally when the Claude API already stores it? With message threads (beta), the API's copy is best-effort and short-lived, and a later request that carries only new messages can fail. Recovery means resending all of the messages from the start and opening a new thread, which the application can do only from a history that it saved itself. The signal to take that path is a Messages API response with a 404 error in which `error.details.error_code` is set to `thread_not_found`.